# Migration note: switching a Claude Messages API cURL script to streaming

A bash script calls `claude-opus-5-6` through the Claude Messages API and waits for one JSON response. The team now wants the reply streamed. This note lists what the change touches.

**Unchanged: address and headers.** The request still goes to `https://api.anthropic.com/v1/messages` with `Content-Type: application/json`, `x-api-key: $ANTHROPIC_API_KEY` and `anthropic-version: 2026-10-21`.

**Changed: the body gains `"stream": true`.**

```bash
curl https://api.anthropic.com/v1/messages \
  -H "Content-Type: application/json" \
  -H "x-api-key: $ANTHROPIC_API_KEY" \
  -H "anthropic-version: 2026-10-21" \
  -d '{
    "model": "claude-opus-5-6",
    "max_tokens": 64000,
    "stream": true,
    "messages": [{"role": "user", "content": "Write a haiku"}]
  }'
```

**Changed: the response format.** The reply becomes a stream of Server-Sent Events (SSE), a series of named events that each carry JSON data.

**Changed: where the metadata is read.** The non-streaming script kept the JSON in `$response` and pulled out three values with `jq`: the top-level `stop_reason`, which is the field that tool-use loops check, and the two token counts under `usage`.

```bash
stop_reason=$(echo "$response" | jq -r '.stop_reason')
input_tokens=$(echo "$response" | jq -r '.usage.input_tokens')
output_tokens=$(echo "$response" | jq -r '.usage.output_tokens')
```

In a stream, the stop reason and the output token count are delivered by the `message_delta` event:

```
event: message_delta
data: {"type":"message_delta","delta":{"stop_reason":"end_turn"},"usage":{"output_tokens":12}}
```

Note the different path. Within this event `stop_reason` is nested under `delta`, whereas `output_tokens` is again under `usage`. The final event of the stream has the data `{"type":"message_stop"}`, and the script can treat it as the end of the reply.